Suppose Claude calls a custom tool that starts a 4-minute test job. Instead of holding back the next Messages API request until the job is over, the application can reply immediately in a `user` message that the work has begun. The reply is a `tool_result` block with the call's `tool_use_id`, such as `toolu_01`, and content such as "Started job 12. The tests are still running." One extra field, `"status": "running"`, turns the call into an async call. This is the async tools feature, supported by Claude Opus 4.8 and newer models.